**Q: About to wire up OAuth for an MCP server from scratch. Does the SDK have anything ready-made?**

Yes. The auth reference in Anthropic's `build-mcp-server` skill advises against hand-rolling auth and says to check the helpers in `@modelcontextprotocol/sdk/server/auth` first. The module ships three of them:

- `mcpAuthRouter()` is an Express router for the full OAuth authorization server surface, covering metadata, authorize and token.
- `bearerAuth` is middleware that validates bearer tokens against a verifier that you supply.
- `proxyProvider` forwards auth to an upstream IdP (identity provider).